**A grading guide with nowhere to live**

How should a chess club's coaching app store its method for annotating amateur games? Its developer keeps the method in one long text constant, with example annotations in a second constant and a list of opening names in a third. The coaches cannot edit any of it without touching application code.

Agent Skills on Claude Platform give this material a defined shape. An Agent Skill is organized as a folder structure, and it uses a file format called `SKILL.md`. The developer creates a folder for the annotation method and writes a `SKILL.md` file for it, following that format in place of a layout of his own. Skills also have their own loading behavior, which he reads up on before arranging the folder. For working with skills over the API, Claude Platform serves the Skills API at `/v1/skills`.